Suppose a review covers pages 1–10 of a 40-page agreement, while Schedules A–D, which start on page 28, hold the IP assignment and the liability cap. The result is a "clean" summary that never saw those terms. The gotchas reference for the contract-review skill in Anthropic's Small Business plugin gives this as a Bad example, because in contracts longer than 20–30 pages the riskiest terms often sit in the schedules, exhibits or "Order Forms" at the end.